Claude Duet ties access to the email address that you entered on its waitlist. If that address doesn't match your Claude account, or doesn't match the Google or Apple account on your phone, you might not get access. People who already use Claude should therefore enter the address on their Claude account when they sign up. Claude Duet is a research preview of Claude, available by invitation on Pro, Max, and Ultra plans in the US, India, Indonesia, Brazil, and Japan.